An HTTP 400 from a request for an RBAC Role's permissions can come with either of two codes, `organization_type_not_supported` or `parent_organization_required`, so the status alone does not tell them apart. An HTTP 404 can come with `rbac_role_not_found`. The place to read the code is `error.details.error_code` in the body of the response. These three are the specific errors of the Claude API's List RBAC Role Permissions endpoint, which may also return the general HTTP errors. The endpoint is beta and restricted to Claude Enterprise organizations.